Printing what an agent says during a Claude Managed Agents session, using the PHP SDK's beta event stream, means walking an array of content blocks. Test each one with `$block->type === 'text'` and read `$block->text` from those that pass. The array is found in `$event->content` on events whose type is `agent.message`.

```php
if ($event->type === 'agent.message') {
    foreach ($event->content as $block) {
        if ($block->type === 'text') {
            print($block->text);
        }
    }
}
```